`read:compliance_activities` is the scope that a Console Admin API key carries for the Compliance API's Activity Feed, the record of organization activity. An organization admin creates the key in Claude Console. Timing decides whether the scope is present: the key carries `read:compliance_activities` only if the admin creates it while the Compliance API is enabled for the organization. A key created while the Compliance API is not enabled lacks that scope.